**Why is the `mcp-tunnel` Secret off limits if the install never finished?**

*Helm gave me a hook error on a Claude Enterprise MCP tunnel. A failed install can't have anything worth saving, can it?*

It can. The `mcp-tunnel` Secret may hold a certificate authority (CA) that is already on the tunnel, so keep the Secret and keep its namespace.

Find the cause in the setup Job's log:

```bash
kubectl -n mcp-tunnel logs job/mcp-tunnel-setup
```

Look that error up among the setup errors and correct it. After that, run setup again. The instructions for running setup again tell you when `helm uninstall` is called for, so follow them instead of removing things on your own.